# Troubleshooting a Claude RAG Classifier for Insurance Tickets

These entries apply to a Python classifier built with the `anthropic` SDK after the Claude Cookbook guide "Classification with Claude" (May 19, 2024), whose notebook sets `MODEL = "claude-haiku-5-5"`. RAG (retrieval-augmented generation) means the prompt includes similar labeled tickets as examples.

**Ambiguous tickets are still mislabeled with RAG alone.** Add chain-of-thought, which is an instruction to reason before answering. In the guide's results this step resolved most edge cases left by earlier approaches, since explicit reasoning helped Claude tell ambiguous tickets apart. The prompt requests this format:

```xml
<response>
<scratchpad>Your thoughts and analysis go here</scratchpad>
<category>The category label you chose goes here</category>
</response>
```

**The returned value contains reasoning along with the label.** The reply needs parsing. End generation at `</category>`, concatenate the text blocks, and take the part after the final `<category>` tag:

```python
response = client.messages.create(
    messages=[{"role": "user", "content": prompt}],
    stop_sequences=["</category>"],
    max_tokens=4096,
    model=MODEL,
)
text = "".join(b.text for b in response.content if b.type == "text")
label = text.split("<category>")[-1].strip()
```

**Billing categories remain confused after adding chain-of-thought.** The guide's own report showed the same pattern on its 68 test tickets. Billing Inquiries had recall of 0.67, meaning some real inquiries were missed. Billing Disputes had precision of 0.82, meaning some tickets labeled as disputes did not belong there. The other eight of the ten categories were perfect on both measures. Telling "I have a question about my bill" from "This charge seems wrong" depends on intent and tone, and in the reported run the reasoning step did not remove these billing errors.